**Checking rate limit headers from PHP**

Rate limit information for the Claude API arrives in response headers, among them `anthropic-ratelimit-requests-remaining` and `anthropic-ratelimit-tokens-reset`. Where PHP code finds them depends on the outcome. A failed call carries them on the exception, in `$e->response`. A successful call exposes them if it was made through `->raw`, the SDK accessor that returns the HTTP response, and each value is fetched with `getHeaderLine()`.

```php
$response = $client->messages->raw->create([
    'model' => 'claude-opus-5-6',
    'maxTokens' => 1024,
    'messages' => [['role' => 'user', 'content' => 'Hello']],
]);

$remaining = $response->getHeaderLine('anthropic-ratelimit-requests-remaining');
$reset = $response->getHeaderLine('anthropic-ratelimit-tokens-reset');
```